**I maintain an old, tangled codebase. My impression is that Claude Code's dynamic workflows are meant for jobs too large for one agent to finish in one go. Is that right?**

Yes. Anthropic aims dynamic workflows, in which Claude orchestrates many parallel subagents, at problems too big for a single agent's single pass, and it singles out complex, legacy codebases. It gives three examples: hunting for bugs across an entire service, carrying out a migration that touches hundreds of files, and stress-testing a plan from every angle before you commit to it. According to Anthropic, dynamic workflows can handle each of these end-to-end.